Nothing has to break when Anthropic declines or withdraws zero data retention (ZDR) for a customer whom a platform marked: the workspace for ZDR traffic might keep answering with no error. A recurring status check is how the platform watches for this. Although ZDR runs under separate terms and in a separate workspace from Enterprise Frontier Safeguards (EFS), the two use one mark on the user profile. The field to poll is therefore `programs.efs.status`, written `Programs.Efs.Status` in the C# and Go SDKs.